A freelance developer named Tomás is sketching an app for an event agency. Some steps need his code to ask Zoom to do something, and other steps need Zoom to tell his code that something happened. He wants to know how those two directions usually fit together.

The Zoom plugin in Anthropic's knowledge-work-plugins repository addresses this in its webhooks subscriptions reference. Webhooks, Zoom's real-time event notifications to an endpoint, are commonly combined with the Zoom REST API in what the reference calls "skill chains." It lists three. REST API → Webhooks creates a meeting and subscribes to events, for tracking the meeting lifecycle. Webhooks → REST API receives an event and fetches details, for recording download on completion. Users API → Webhooks creates a user and subscribes to user events, for user lifecycle tracking. Tomás can match each feature of his app to one of these three patterns.